# Test plan for an advisor tool integration

An integration test needs an advisor call it can count on. With the Messages API advisor tool (beta), where an executor model consults a higher-intelligence advisor model, `tool_choice` provides one. The field is spelled `toolChoice` in Java and PHP and `ToolChoice` in C# and Go. In Python:

```python
response = client.beta.messages.create(
    model=EXECUTOR_MODEL,  # must accept forced tool use
    max_tokens=4096,
    betas=["advisor-tool-2026-03-01"],
    tools=[{
        "type": "advisor_20260301",
        "name": "advisor",
        "model": "claude-opus-5-6",
        "caching": {"type": "ephemeral", "ttl": "5m"},
    }],
    tool_choice={"type": "tool", "name": "advisor"},
    messages=messages,
)
```

| Case | Setup | Expected result |
| --- | --- | --- |
| Rejected model | Executor that rejects forced tool use | `400 invalid_request_error` |
| Rejected thinking mode | `thinking: {type: "enabled"}` (manual extended thinking) rather than adaptive thinking | `400 invalid_request_error` |
| Streamed result | Streaming request | `advisor_tool_result` arrives complete in one `content_block_start`, with no deltas, and executor output resumes |
| Streamed usage | Streaming request | A `message_delta` follows with advisor counts in `usage.iterations` |
| Totals | Any successful call | Each top-level `usage` field equals the sum over executor iterations, excluding advisor tokens |
| Advisor cache | Second advisor call in the same conversation | `cache_read_input_tokens` is non-zero on that `advisor_message` iteration |

Two notes explain the last rows. Do not assert that top-level `input_tokens` matches a prompt's size: each executor iteration re-sends the growing conversation, so the sum is larger than any one prompt, and cost checks should use `usage.iterations`. The cache case passes because each advisor prompt extends the previous one by one segment, letting a call read the entry its predecessor wrote and pay only for the delta.